Someone who uses Claude in a browser, on a desktop, on a phone and also from a terminal through Claude Code does not need a different subscription for each place. A single unified subscription reaches all of them when it is a Team or Enterprise plan. The caveat concerns older Enterprise plans, where the terminal tool is limited to Premium and Chat + Claude Code seats.